Who will read the output and what it is for, why a constraint was imposed, how the result will be put to use, and which problem prompted the request: these are the four kinds of background that Anthropic recommends spelling out for an AI model. Each tells the model something about the goal behind an instruction. They are listed under "When to provide context" in the claude.com article "Best practices for prompt engineering for 2026."